**A skill missing from an MCP listing can still be loaded**

Absence from a catalog does not show that a Model Context Protocol (MCP) server lacks a skill. Servers supporting the Skills extension (`io.modelcontextprotocol/skills`) are allowed to list only some of their skills, or none, in `skills/list`. A host application is therefore required to accept a skill URI and load from it whether or not the skill was listed. The server obligation behind this is that each skill it serves MUST get a response from `skills/get`.